A dated activity or signal inside the reporting window is the evidence needed before a score jump, an intent jump, or a shift in opportunity stage or amount can be reported as a change. Lacking it, Claude is to show the present figure only as context. The reason given is that score and CRM field values are returned without history, which rules out writing them in an old → new form. This rule appears in Step 1 of the `watchlist` skill in the partner-built Common Room plugin.